**`CLAUDE_CODE_USE_MANTLE`**

`CLAUDE_CODE_USE_MANTLE` is the environment variable that enables Mantle in Claude Code. Mantle is the Amazon Bedrock endpoint that serves Claude models through the native Anthropic API shape. AWS credentials must already be configured. Set the variable to `1` and set the AWS region along with it.

In Bash or Zsh:

```bash
export CLAUDE_CODE_USE_MANTLE=1
export AWS_REGION=us-east-1
```

In PowerShell:

```powershell
$env:CLAUDE_CODE_USE_MANTLE = "1"
$env:AWS_REGION = "us-east-1"
```